Anthropic's oncall-kit, an unmaintained reference implementation for Claude-assisted on-call, says standing work is where agent token spend lives, and it is built to keep that spend low. The handoff runs weekly. The alert-watch routine is event-driven, so it costs nothing when nothing fires, and an alert storm is batched into one triage. The kit has **no fast-polling items**. After a fix, verification consists of three bounded checks rather than a polling loop.